Two environment variables and a working directory are the inputs for a long-running Python worker that executes tools for a self-hosted Claude Managed Agents environment. `ANTHROPIC_ENVIRONMENT_ID` says which environment to serve, `ANTHROPIC_ENVIRONMENT_KEY` authenticates, and the example uses `/workspace` as `workdir`. Inside an async function:

```python
environment_key = os.environ["ANTHROPIC_ENVIRONMENT_KEY"]
environment_id = os.environ["ANTHROPIC_ENVIRONMENT_ID"]
async with AsyncAnthropic(auth_token=environment_key) as client:
    worker = EnvironmentWorker(
        client,
        environment_id=environment_id,
        environment_key=environment_key,
        workdir="/workspace",
    )
    task = asyncio.create_task(worker.run())
    with contextlib.suppress(asyncio.CancelledError):
        await task
```

Stop the worker by cancelling `task`, not by killing the process. The class doing the work comes in through `from anthropic.lib.environments import EnvironmentWorker`.